Halfway through a conversation, Sofia's travel-planning agent needs a different system prompt and a different set of tools: searching first, booking later. She built it on the Anthropic Python SDK's tool runner, `client.beta.messages.tool_runner()`, with default settings. By default the runner keeps its conversation in a message thread, and `system` and `tools` cannot change during a run. The exception is a runner created with `thread=False`:

```py
runner = client.beta.messages.tool_runner(
    max_tokens=1024,
    model="claude-sonnet-5-6",
    tools=[search_flights],
    messages=[{"role": "user", "content": "Find a flight to Lisbon."}],
    thread=False,
)
```

`search_flights` is her own `@beta_tool` function. Passing `thread=False` also changes what is sent: the whole history goes out with every request. For an agent whose `system` and `tools` stay fixed, the default thread imposes no such obstacle and needs no argument.